To make a Claude Code slash command manual-only, the author gives the value `true` to a frontmatter field in the command's Markdown file:

```markdown
---
disable-model-invocation: true
---
```

Choosing a model for the command, such as `opus`, `haiku` or `sonnet`, is handled by another YAML frontmatter entry, which is simply called `model`. Both fields appear in the frontmatter quick reference of the command-development skill in the plugin-dev toolkit.